**Q: Once I submit a counter-notice, my video comes back right away and stays up even if the claimant sues, yes?**

No on both counts, according to the counter-notice gate (the pre-delivery warning) in the takedown skill of Anthropic's claude-for-legal ip-legal plugin. If the original claimant files suit within 10–14 business days after your DMCA counter-notice, the content stays down pending the suit; the gate cites 17 U.S.C. §512(g)(2)(C) for this. If the claimant does not sue within that window, the host must restore the content within 14 business days of your counter-notice. Restoration therefore follows the waiting window and depends on no suit being filed in it.